**SSH server and shell requirements for Claude Desktop SSH sessions**

SSH sessions in Claude Desktop run Claude Code on a remote machine, and two of their requirements concern how that machine handles SSH. The SSH server requirement is that SFTP is enabled. The shell requirement is that the shell set for your account on the remote machine runs commands sent over SSH. Both apply to the remote machine, alongside its platform, home directory, and network requirements.